Writing a parser for pushed job updates, Arjun guessed that each message held only the changed fields, so he began building logic to merge them into a local copy.

No merging is needed with the MCP Tasks Extension (SEP-2663, created 2026-04-27, Final). Every `notifications/tasks` notification carries a complete `DetailedTask`, the task object for the current status, identical to what `tasks/get` would have returned at that moment. A completed task looks like this:

```json
{
  "jsonrpc": "2.0",
  "method": "notifications/tasks",
  "params": {
    "taskId": "786512e2-9e0d-44bd-8f29-789f320fe840",
    "status": "completed",
    "createdAt": "2025-11-25T10:30:00Z",
    "lastUpdatedAt": "2025-11-25T10:50:00Z",
    "ttlMs": 60000,
    "pollIntervalMs": 5000,
    "result": {
      "content": [
        { "type": "text", "text": "Operation completed successfully." }
      ],
      "isError": false
    }
  }
}
```

Arjun's MCP client can read the identifier, status, timestamps, `ttlMs`, `pollIntervalMs` and final `result` from one message. The SEP is a historical record, and the current MCP specification is authoritative.